**Checking something before a code review: for workflow runs on an `anthropic_beta_agent`, `predefined_agents = []` means the same as null, correct?**

Correct. In the Anthropic Terraform provider, null and an empty list both mean no predefined agents for `multiagent.multiagent_20261001.workflows.enabled.predefined_agents`, and null is the default. The attribute lists the predefined agents that a workflow run's plan can use. If you fill it in later, it accepts at most 20 entries. The configuration below gives workflow plans no predefined agents, just as a null value would:

```terraform
multiagent = {
  multiagent_20261001 = {
    workflows = { enabled = { predefined_agents = [] } }
  }
}
```